**Our marketing team opens the same dashboards every Monday morning to look at campaign numbers. Can Claude in Slack just send them to us, or does somebody have to ask each week?**

Nobody has to ask each week. Claude Tag, which you use by mentioning @Claude in Slack, can schedule a weekly campaign metrics digest. Post one message in the channel describing the report and when it should arrive, and that message sets up the recurring post.

The channel needs a data warehouse connection, such as BigQuery or Snowflake, because Claude runs queries there to get the numbers. Ask `@Claude what can you access from this channel?` to find out whether yours has one. If it's missing, an admin can add it.